# Preconditions table: fixes for self-hosted Claude Managed Agents that depend on a check

Several remedies for self-hosted Claude Managed Agents, a product whose access is requested from the Anthropic account team, are correct only after something has been verified.

| Action | Verify first |
|---|---|
| Make sure the latest release is running | No upgrade or rollback is partway through |
| Add `--force-conflicts` to the Helm command | `.spec.replicas` is the sole conflicting field |
| Delete a setting | A `has invalid keys` message names it |
| Terminate a database transaction | The migration log shows it is blocking, and it cannot be left to finish |

**Latest release.** Confirming it is normally the opening move in troubleshooting. An operation in progress is the exception.

**Replica conflict.** On Kubernetes, Helm raises this conflict when something else made the last change to the number of replicas. The same command is run again with the flag.

**Unknown setting.** The message `'server' has invalid keys: {setting}` identifies a setting that does not exist in the release being started. Remove it and repeat the command. Kubernetes keeps these settings in the server values file, under `server.config`.

**Blocked migration.** The migration is the schema change that runs ahead of server startup, as a Job on Kubernetes. Its log repeats `a migration still waits for {lock}` or `the database ended a migration's wait for {lock}` while another transaction blocks it. Ending that transaction discards whatever it has not committed. When waiting is not possible, use:

```sql
SELECT pg_terminate_backend(<pid>);
```

Take the `pid` from the log line, or, when none is printed, from `pg_blocking_pids(pid)` on the waiting migration's `pg_stat_activity` row. The next `helm upgrade` follows after the Job finishes or fails.